A warehouse dispatch tool lets a Claude agent call a carrier's quote service that takes a long time to answer, and a supervisor approves some actions by hand. While the app waits, the agent's messages stop appearing on screen.

The cause is the shape of the basic event loop for Claude Managed Agents in the C# SDK (methods under `client.Beta`). The loop reads the session's event stream like this:

```csharp
await foreach (var e in stream.Enumerate())
{
    // handle each event
}
```

Written this way, it answers one tool call at a time. An awaited custom tool (a tool that the client runs itself) or a pending human approval holds up every event behind it. The remedy is to move slow custom tools and approvals into their own tasks, so that the `await foreach` loop keeps reading the stream while they run.